Everyone who joins a Zoom Video SDK session has to use exactly the same `topic` / `sessionName`, and that value heads the list of details to copy and paste when reporting a problem. The other items are `userName`, the `password` / `sessionPasscode` (if used), the SDK version and, if applicable, the UI Toolkit version. The Zoom plugin for Claude groups these as session basics, step two of its reference "Video SDK Triage Intake (What to Ask First)".